Choosing when a rule fires means picking one of five event types. Watching commands sent to the Bash tool takes `event: bash`, and watching the Edit, Write and MultiEdit tools takes `event: file`. A completion check at the moment Claude wants to stop uses `event: stop`. Reacting to a user submitting a prompt uses `event: prompt`, and covering every event uses `event: all`. These values go in the frontmatter of rule files for hookify, the plugin in Anthropic's claude-plugins-official repository.